**Where `--settings`, managed and plugin settings appear for a Claude Code mod**

Values given to Claude Code through `--settings` show up in a mod's `settings.read` hook under the layer called `flag`. Managed settings arrive under `policy`, and whatever enabled plugins supply arrives under `plugin`. These layers are entries in `e.layers`, the per-source array available from Claude Code v2.1.304. A mod can request the managed settings directly, as below, but the same call does not accept `plugin` as a `source`; that name exists only as a layer.

```javascript
$.settings.read({ source: 'policy' })
```